Before Claude can produce a design with Claude 3D Builds (in beta for Pro, Max, and Ultra plans), one capability has to be enabled. To enable it, open Settings > Capabilities and switch it on there. The label depends on the layout: the updated Settings layout calls it Create and edit files, and otherwise it appears as Cloud code execution and file creation.